"It feels like me, but how would I know?" A podcast host reads an AI rewrite of his show notes and distrusts his own ear. He wants something firmer than an impression of whether the text resembles his writing.

The Claude marketplace plugin Idiolect answers with a score. Each draft or rewrite that its connector returns is scored on LUAR, a voice-fidelity metric, meaning a measure of how closely a text matches a person's writing voice. The Idiolect listing describes LUAR as validated and says that, because of it, "the match is measured, not guessed." The host first captures his voice from a few things that he has actually written, and the drafts and rewrites that follow are each scored. The plugin has a tool named `score_voice`, and scoring text is free.